Scripts that sync membership from an identity provider or an HR system write that system's members and roles into a Claude Console organization through the Admin API. Such a script becomes a risk to admins when its credential can manage admins, meaning it can invite an admin, grant the admin role, or change or remove an admin. In that case the script can remove the organization's admins or take away their admin role, so check how it treats them.